**The trade-off behind tightly scoped answers**

Faster, cheaper responses that stay inside the boundaries of the request are what Claude Sonnet 5 produces when its effort parameter is set to `low` or `medium`. The cause is strict adherence to effort levels, which is strongest at the bottom of the range. One caution applies: a task of moderate complexity may receive too little thinking at `low` effort, so that combination deserves checking.